Marcus writes backend code for a bicycle courier company and is adding Claude, accessed through Google Cloud's Vertex AI, to the dispatch console. His systems number everything with their own counters, so when he returns a function's output to Claude he labels it with a fresh number from his job queue.

That label has to come from Claude instead. In tool use, Claude requests a function call with a tool use block, and that block has its own ID. The tool result block that carries the output back has a field named `tool_use_id`, which must match the ID of the original tool use block. In Python, Marcus reads it from the response, where the tool use block in this example is at index 1:

```python
{
    "type": "tool_result",
    "tool_use_id": response.content[1].id,
    "content": result,
    "is_error": False
}
```

His queue number stays in his own records.